# How to send a first Claude API request with cURL

Raw HTTP is the right approach to the Claude API in two situations: you need direct HTTP calls, or your programming language has no official Anthropic SDK. The steps below use cURL from a bash shell to call the Messages API, which takes a list of conversation messages and returns Claude's reply.

**Step 1: store the key.** Put your API key in the environment variable `ANTHROPIC_API_KEY`:

```bash
export ANTHROPIC_API_KEY="your-api-key"
```

**Step 2: prepare the headers.** The request goes to `https://api.anthropic.com/v1/messages` and carries three headers. `Content-Type: application/json` describes the body. `x-api-key: $ANTHROPIC_API_KEY` sends the key from step 1. The third header is `anthropic-version: 2026-10-21`.

**Step 3: write the body.** A basic body is a JSON object with three fields: `model`, `max_tokens` and `messages`. The `messages` value is an array, and each entry has a `role` and a `content`.

**Step 4: send it.** This request asks `claude-opus-5-6` a single question:

```bash
curl https://api.anthropic.com/v1/messages \
  -H "Content-Type: application/json" \
  -H "x-api-key: $ANTHROPIC_API_KEY" \
  -H "anthropic-version: 2026-10-21" \
  -d '{
    "model": "claude-opus-5-6",
    "max_tokens": 16000,
    "messages": [
      {"role": "user", "content": "What is the capital of France?"}
    ]
  }'
```

Each `-H` option adds one header, and `-d` supplies the JSON body. The `x-api-key` header is written in double quotes so that bash substitutes the variable's value. A developer working in a language without an official SDK reproduces this URL, these three headers and this body with that language's HTTP client.